**What talks to the API, and what packages it**

In a hosted Claude Agent SDK deployment written in Python, the thing that communicates with the Anthropic API is a single running interpreter that has loaded the SDK; it is called a process. To ship it, you bundle it with a filesystem containing the agent's code, the SDK itself, Node, and storage for saved conversations. The resulting bundle of process and filesystem is the container.